**Q: IT wants me to back up my local Claude work before we move from chat-only to the unified HIPAA configuration. It's on my own laptop, so isn't it safe?**

No, being local doesn't protect it. After your Claude Enterprise organization makes this move, your computer can permanently delete local work that has been idle for 30 days, or for the cleanup period your organization sets. The cleanup affects Code tab sessions in Claude Desktop, Cowork (local mode) tasks, and Claude Code transcripts and prompt history.

Deletion can start within minutes of the app next opening, so back up before the Primary Owner applies the configuration. Export of Cowork and local sessions also becomes unavailable afterward.